**Q: Any naming convention for servers in `mcp_servers`, or is any string fine?**

Pick something short that uses only ASCII letters, digits, hyphens, and underscores. `example-mcp` is a good model. In the MCP connector (beta, Messages API), `name` is the unique identifier of a remote Model Context Protocol server:

```json
{
  "type": "url",
  "url": "https://example-server.modelcontextprotocol.io/sse",
  "name": "example-mcp"
}
```

The convention matters on Claude Opus 5.6 and Claude Sonnet 5.6, where the API checks server names. A name that is empty, too long, or contains an unsupported character (the colon in `localhost:8080`, for instance) returns a 400 with error code `mcp_server_name_invalid`. A short name from that character set avoids the error. Repeat the same value as `mcp_server_name` in the server's `mcp_toolset` entry in `tools`.